A business development manager wants a list of new companies that shows headcount, revenue and location, plus any recent headlines she can mention in an opening email. In Common Room, a `ProspectorCompany` query, for companies not yet in Common Room, returns only `id` and `name` by default.

The Common Room plugin's prospect skill therefore has Claude request `primaryWebsite`, `employees`, `revenueRange`, `subIndustry`, `technologies`, `raised` and `location` in the query itself, so no second call is needed. Prospector doesn't cover recent news, so Claude then runs a quick web search on the top 3–5 companies for funding, product launches and leadership changes. The findings appear as brief annotations next to each company.